**Extra data legs in the cash-flow-snapshot skill**

Anthropic's small-business plugin, published in the GitHub repository anthropics/knowledge-work-plugins, includes a skill called cash-flow-snapshot. One of its reference files, `v2_sources.md`, is titled "More sources". It feeds additional data legs into the existing forecast model: accounting ledgers, Shopify and Ramp. The forecasting logic stays as it was, and the new legs only widen what the model can see. Claude is told to fetch all of them in a single parallel batch, on the reasoning that an owner gives up waiting for a forecast that touches five systems one after another.

Ledgers are treated as peers. Whichever of MYOB, NetSuite, QuickBooks, Xero or Zoho Books is connected provides the ledger legs: accounts receivable (AR) aging with due dates, accounts payable (AP) with due dates, recurring fixed costs and the cash balance. Some ledgers cannot provide all four.

Shopify contributes inflow timing. For a commerce business this is often the largest single inflow, so Claude pulls orders, payouts and the payout schedule, then models the dates of payouts. A forecast built on order dates is too optimistic by exactly the settlement lag.

Ramp contributes spending that the books have not caught up with. The skill calls card spend that has been made but not yet coded the most common reason a cash forecast is quietly wrong. Outstanding card transactions and unsubmitted expenses therefore enter as a known outflow even without a ledger entry, with a statement of what was added and from where.

Four rules carry over unchanged. Confidence bands rest on each customer's historical payment variance. Risk flags name the customer, the amount and the days overdue. The CSV path remains fully supported and yields the same forecast. Numbers are never invented, and a system that returned nothing is named as unavailable.